The `backend` key under `store`, written `store.backend` or `CMA_STORE__BACKEND`, picks the storage of a self-hosted Claude Managed Agents server. It accepts `memory` and `postgres`, and `memory` is the default. Everything in the `memory` store is erased when the server restarts. Switching to PostgreSQL in the YAML settings file looks like this:

```yaml
store:
  backend: postgres
```

The `postgres` value also requires a PostgreSQL connection string in `store.database_url`, which has no default.